Which setting answers which need when narrowing Claude API access for a Google Cloud workload under Anthropic's Workload Identity Federation (WIF)? Refusing Google identity tokens meant for another consumer is the job of `audience`. Limiting the federation rule to a single project's nodes on Google Kubernetes Engine (GKE), for `format=full` tokens, calls for a `condition` such as `claims.google.compute_engine.project_id == "my-project"`. Tying the rule to the service account's readable address uses `claims.email`, and tying it to the account's stable numeric ID uses `claims.sub`.